**We already have Server-side Auto mode checks switched off. Can we leave it that way and keep the local check after February 2027?**

No. Claude Code's built-in safety check for Auto mode ends for all organizations on February 16, 2027, at 10 AM Pacific Time (18:00 UTC), and no setting restores it afterward. That includes **Server-side Auto mode checks** (`inferenceGatewayAutoModeServerChecks`), which has the built-in check review actions only while that check exists.

After the end, Claude Desktop users on an LLM gateway can see approval requests and refusals for actions that need a review, even on devices where the setting is off. If your gateway or provider can't return verdicts by then, turn off **Allow Auto mode** (`autoModeEnabled`).